**Receiving Claude response chunks asynchronously in Java**

When a Java program wants Claude API stream events handed to a callback, it uses the asynchronous side of the Anthropic Java SDK. The program calls `async()` on its client, starts the stream with `createStreaming` and a `MessageCreateParams` request, and registers the callback with `subscribe()`. The object that offers `subscribe()` is an `AsyncStreamResponse`, found in `com.anthropic.core.http`; synchronous clients get a `StreamResponse` instead.

```java
AnthropicClient client = AnthropicOkHttpClient.fromEnv();

client.async().messages().createStreaming(params).subscribe(chunk -> {
    System.out.println(chunk);
});
```